The `rbac_roles` endpoints of the Claude Admin API expose a Claude Enterprise (claude.ai) organization's custom roles for reading:

```text
GET /v1/organizations/rbac_roles
GET /v1/organizations/rbac_roles/{rbac_role_id}
GET /v1/organizations/rbac_roles/{rbac_role_id}/permissions
```

They return the organization's custom roles, a single role, and the permissions a role grants. All three use `GET`, because the API cannot change custom roles or their group attachments. Both are managed in claude.ai organization settings at https://claude.ai/admin-settings.